A consultant is advising a sporting goods chain whose leaders want to begin with a sweeping, company-wide AI program. She is looking for evidence on how retailers that succeeded with AI got started.

Anthropic reported a pattern in its article on the Enterprise AI Transformation Guide for Retail. The organizations pulling ahead each did three things in sequence. They started with a specific operational problem, they proved value within weeks, and they expanded from there.

Anthropic illustrated the pattern with three companies. Shopify deployed Claude to power its Sidekick assistant for merchants, L'Oréal built a multi-agent system with Claude at the core, and Lotte Homeshopping deployed an AI assistant for partner suppliers. Applied to her client, the observation points to choosing one defined operational problem first and widening the effort once its value has been shown.